**Local archiving in Zoom uses the same token scope as local recording, I assume?**

No, archiving has its own scope and its own API. In the classic OAuth scopes reference of the Zoom plugin for Claude (in `anthropics/knowledge-work-plugins`), `meeting_token:read:admin:local_archiving` is described as "View local archiving meeting token information" and is associated with Get a meeting's archive token for local archiving. Local recording is handled by `meeting_token:read:local_recording` and `meeting_token:read:admin:local_recording`, which are associated with Get a meeting's join token for local recording. The archiving API returns what its name calls an archive token rather than a join token, and the reference lists only an admin scope for it among the `meeting_token` scopes.